Tomás has improved the agent that triages his clinic-supply company's invoices, yet the automated runs are still tied to version 1. He wants to move them forward and keep a way back.

In Claude Managed Agents, the `agent` parameter of the Update Deployment endpoint (`POST /v1/deployments/{deployment_id}`, beta header `managed-agents-2026-04-01`) decides which agent the deployment, a configured agent instance, uses. It takes two forms. A plain agent ID string re-pins the deployment to that agent's latest version:

```json
{"agent": "agent_011CZkYpogX7uDKUyvBTophP"}
```

The second form is an `agent` object with both id and version specified, which lets Tomás name an exact version, including the earlier one. An update meant to change something else should omit `agent`, since resending the ID string re-pins to the latest version. The field cannot be cleared.